**What follows `/invoke` in a Google Cloud endpoint**

`/invoke` is the last segment of the base URL on Claude Models on Google Cloud (Anthropic managed). It marks the point where the ordinary Claude API path is attached. The path itself is not altered, so the Messages API path `/v1/messages` produces this full endpoint:

```text
https://claude.googleapis.com/v1/projects/{project}/locations/global/workspaces/{workspace}/invoke/v1/messages
```

Replace `{project}` with your Google Cloud project ID and `{workspace}` with your workspace ID, which starts with `wrkspc_`.